**Read marks: `clear` and `unsure`**

A read mark is the tag that the Claude for Manufacturing `daily-production-report` skill attaches to every label on a floor plan, and it is either `clear` or `unsure`. A label earns `unsure` when it is small, rotated, overlapped, cut off or low-contrast. The skill tells Claude never to propose an asset match from such a label. Claude is to quote what it read, add a question mark, and ask the user for a correction.